**Most of our older machines have no sensors at all. I assume that makes breakdown-to-next-report useless for them?**

It still runs. The skill, from the Claude for Manufacturing plugin, describes an asset with no sensor data as very common, since most machines are not instrumented. In that case it tells Claude to proceed on the remaining evidence: the maintenance history, the technicians' close-out notes, photos and the manufacturer's manual. The same path applies when the historian export, which normally supplies the sensor window around the failure, is not available. One condition comes with it: Claude has to say clearly in the output that sensor evidence was unavailable.